The 2026 State of AI Agents Report from Anthropic argues that organizations integrating AI agents across the full development process can compound their gains. What might be a 10-15% improvement in coding speed, it says, can become meaningful acceleration of entire project timelines. Because reported time gains were nearly even across development activities, the report concludes that success is less about picking the "right" use case and more about systematic adoption.